**Q: I generated the log zip while in standard Claude Desktop. It only has logs from that mode, right?**

No. The `.zip` file from **Help > Troubleshooting > Show Logs in Finder** (**Show Logs in File Explorer** on Windows) includes app log lines from both standard Claude Desktop and Claude Desktop on third-party (3P). A Claude Desktop diagnostic report includes lines from both modes too. The mode that you're in when you create the report or the zip makes no difference to this. One made in standard mode includes log lines from 3P, and one made in 3P mode includes log lines from standard mode.